**Q: My template has nothing to do with regulatory filings. I take it Claude can ignore the SEC guidance in the 3-statement-model skill?**

A: Correct. The 3-statement-model skill in Anthropic's anthropics/financial-services repository points to `references/sec-filings.md` for detailed guidance on extracting data from SEC filings, namely the 10-K and 10-Q. Claude is directed there if the template specifically requires pulling data from those filings. The skill states that this reference "is only needed when populating templates with public company data from regulatory filings." A template with no such requirement can be completed without the reference file.